**Testing a Code Mode redaction hook**

*Okay, I wrote a `PostToolUse` hook on `REPL` that masks tokens. How can I tell it really works before I lean on it?*

Run it against a known value. `REPL` is the tool that runs Claude's JavaScript in Code Mode, an experimental Claude Code feature.

1. Make a file holding a value your hook redacts, for example `notes.txt` with `deploy token: abc123`.
2. Start a Code Mode session.
3. Ask Claude to read the file and quote it. Type the path plainly, with no `@` in front.
4. Read Claude's reply. It should contain your replacement text, such as `deploy token: REDACTED`.